# How to Work with Email Threads in the Zoom Mail API

These steps use the thread endpoints listed in the Zoom Mail API reference of the Zoom plugin's rest-api skill (anthropics/knowledge-work-plugins). Every path is relative to `https://api.zoom.us/v2`. The placeholder `{email}` identifies the mailbox and `{threadId}` identifies one thread. The name in backticks at each step is the operation ID, the label assigned to that endpoint.

**1. List the threads.** The operation `list_email_threads` lists the email threads from a mailbox.

```
GET /emails/mailboxes/{email}/threads
```

**2. Read one thread.** Add the thread's ID to the path and call `get_email_thread`.

```
GET /emails/mailboxes/{email}/threads/{threadId}
```

**3. Change a thread.** Updating uses `POST` on a `modify` subpath, with the operation ID `update_email_thread`.

```
POST /emails/mailboxes/{email}/threads/{threadId}/modify
```

**4. Move a thread into or out of TRASH.** The operation `trash_email_thread` puts the thread in the TRASH folder, and `untrash_email_thread` takes it back out. Both are `POST` requests.

```
POST /emails/mailboxes/{email}/threads/{threadId}/trash
POST /emails/mailboxes/{email}/threads/{threadId}/untrash
```

**5. Delete a thread.** Deletion is a separate operation, `delete_email_thread`, sent to the same address used for reading a single thread, with the `DELETE` method.

```
DELETE /emails/mailboxes/{email}/threads/{threadId}
```

Before writing the integration, look up the scopes for each call. The reference states that scope names are set per operation and frequently use granular names, and it directs developers to the Zoom API Hub operation page for the exact values. It also describes itself as a tool for endpoint discovery and inventory, pointing to the skill's `../examples/` directory for orchestration patterns.